Duplicate actions in a Zoom Meeting SDK Electron app can be avoided by making callback, promise and event handlers idempotent, so a repeated call does not repeat the effect. The app should also treat reconnects and waiting-room transitions as cases with their own explicit handling, and tie each meeting or session state change to the identity and role of the participant. These three practices form the event and state handling check in the Meeting SDK Electron 5-Minute Preflight Runbook from the partner-built Zoom plugin for Claude.